**Choosing a distance function for two embedding vectors**

To measure how related two pieces of text are, a developer converts each into an embedding (a numerical vector) and calculates the distance between the vectors. Which function to use for that calculation is a fairly open choice. "Cosine similarity is a popular choice, but most distance functions will do fine," according to the frequently asked questions in Anthropic's Claude Cookbooks guide to Voyage AI embeddings, found at `third_party/VoyageAI/how_to_create_embeddings.md`.